**Reducing the damage from an exposed API key**

If a Claude API key falls into the wrong hands, the organization risks leaked data and bills for usage it never intended. Restricting covered requests to trusted IP ranges makes such a key much harder to exploit. The feature that does this is IP allowlisting. Because it is a beta, expect that settings and behavior may change, and note that it falls under your agreement with Anthropic, such as the Commercial Terms of Service and the Service Specific Terms.